**I delete last turn's reminder from the history before adding a new one, so the nudges don't accumulate. Is there a cleaner way with the Claude Messages API?**

Use a turn-scoped system message. It is a mid-conversation system message that renders for a single turn and costs nothing afterward. It suits recurring nudges from an agent harness, such as "the user hasn't heard from you in a while" sent after each batch of tool results.

With turn-scoped messages, the model gets only the newest copy of the reminder, so old copies don't pile up. You also remove nothing from the history. That matters for prompt caching, where a hit requires the prefix to match a recent request byte for byte. Mid-conversation system messages need a supported model, such as `claude-opus-5-6`.